Ahead of a committee meeting, a risk officer at a regional bank is asked what happens to the bond book if rates jump or fall sharply, and which holdings would drive the gains or losses.

The scenario step of the `/review-fi-portfolio` command covers both questions. The command belongs to the LSEG Financial Analytics Plugin, a partner-built plugin in Anthropic's anthropics/financial-services repository. It tells Claude to call the `yieldbook_scenario` tool with seven rate shifts, measured in basis points (bp, hundredths of a percentage point):

```
-200bp, -100bp, -50bp, 0bp, +50bp, +100bp, +200bp
```

The shifts are symmetric: three down, three up, and an unchanged case at 0bp. Claude is also told to identify which bonds contribute most to upside and downside risk. The results appear in the final report as a scenario P&L (profit and loss) table with risk contributors.